The description on a Claude plugin's listing in Anthropic's directory is text that the developer writes in the plugin folder. It should say what the plugin does, explain how to use it, and state what data the plugin sends. An expense plugin, for example, would mention that receipt details go to the user's account through its MCP server. The directory takes this text from the plugin's `README.md`.